Claude Code's self-hosted runner changed in two ways in version 2.1.323 (November 12, 2026). First, the exit code of an on-demand runner whose work order was superseded was reverted to 1, after 2.1.321 and 2.1.322 had changed it to 0. Second, a session waiting at a connector's approval prompt or sign-in inside a running tool was changed to be released as paused when it reaches the idle or lifetime limit. A late answer resumes that session from a fresh clone.